Giving a participant the wrong dose, enrolling someone ineligible, skipping informed consent, or not reporting a serious adverse event (SAE) can each touch participant safety, rights or welfare, or the integrity of the data and results. Anthropic's clinical-trial-protocol skill, in the life-sciences repository, classes departures with those effects as major deviations. A small documentation error, or a visit held outside its window where that is clinically acceptable, leaves safety, rights and data integrity untouched, so the skill labels it a minor deviation.